**Three sign-in activity types in the Compliance API**

`abuse_decision_received`, `anonymous_mobile_login_attempted` and `apple_watch_login_succeeded` are among the sign-in-related activity types in the Claude API's `GET /v1/compliance/activities` feed. `abuse_decision_received` means an external anti-abuse service reported a consequential decision about a sign-in or sign-up attempt. `anonymous_mobile_login_attempted` means an anonymous mobile login was attempted. `apple_watch_login_succeeded` means a user's Apple Watch was signed in to Claude through the Claude app on their iPhone.